**Q: My app inserts a little "still working, thanks for waiting" `user` message, and the next `user` message delivers the async tool's output. Claude's Messages API rejects the pair. What are my options?**

You have two. The delivered output is a late result, a `tool_result` sent after the call was first answered with `status: "running"`. The Messages API merges consecutive `user` messages, so your notice lands ahead of that result and causes the 400 error `` `tool_result` blocks must come before other content ``. One fix is to move the notice so that it comes after the results. The other is to drop it. If Claude has no use for the notice, dropping it is simpler. An image in that earlier message has the same two fixes.